Random variation within strict boundaries is one way to express a generative aesthetic in code. Bifurcation and phase transitions are a second, and order emerging from disorder is a third. Claude is pointed to these three ideas, as things to consider, when the philosophy it has written for a p5.js artwork is about controlled chaos. The suggestions come from the core algorithm guidance of algorithmic-art, a skill that Anthropic keeps in its anthropics/skills repository.